**847 records in, one summary line counted**

When a tool returns 847 customer records to Claude's running script and the script prints a short summary of the top 5, the records add nothing to input or output token usage. Only two things are counted from that exchange: the final result of the code execution and the response Claude writes. This counting rule belongs to programmatic tool calling on the Claude API. The feature needs code execution version `code_execution_20260120` or newer and is priced the same way as code execution.